**Q: If I put `max_items = 0` on the `anthropic_beta_bedrock_memory_stores` data source, I get an empty list back, right? I was going to use that as an off switch.**

That won't work, because 0 has the opposite effect. In this Anthropic Terraform provider data source, which lists memory stores, `max_items` is an optional Number that sets the maximum number of items to fetch. When it is unset or 0, all items are fetched. A value of 0 therefore behaves the same as omitting the argument.

To cap the result, give it the largest count you want. This block fetches at most 10 memory stores into the read-only `items` list:

```hcl
data "anthropic_beta_bedrock_memory_stores" "capped" {
  max_items = 10
}
```